**`too_many_connector_requests`**

`too_many_connector_requests` is an error code that the Claude API's Get Connector Request endpoint (`GET /v1/organizations/connector_requests/{directory_connector_id}`) can return. It comes with HTTP status 400, and the code appears in the response body as the value of `error.details.error_code`. The endpoint can also return the general HTTP errors that apply to any method. Get Connector Request is part of the Connectors API, which is in beta and available only to Claude Enterprise organizations.